New hires at Aisha's agency can't tell what `fmt-tool` does when they browse plugins in Claude Code. She is about to edit the plugin's identifier to something friendlier, and forty colleagues already have it installed.

She should leave `name` alone. A Claude Code plugin's `name` is its identifier: users reference it in the `enabledPlugins` and `pluginConfigs` settings keys and in `/plugin install`. Changing it breaks every existing install.

The label that users see in `/plugin` has its own field, `displayName`, set in `plugin.json`. Aisha adds it and keeps `name` unchanged:

```json
{
  "name": "fmt-tool",
  "displayName": "Code Formatter"
}
```

Existing installs, settings keys and install commands keep working. If the `name` itself ever must change, a top-level `renames` map in `marketplace.json` lets Claude Code migrate existing users.